**We run self-hosted sandboxes today. What would we be taking on by moving to self-hosted Claude Managed Agents? The names sound almost identical.**

You would add the service. With self-hosted sandboxes, you host only the isolated workspaces where an agent's tools run, while Anthropic hosts the service and the model. Self-hosted Managed Agents extends that arrangement: you keep the sandboxes and also host the service, meaning the API, the agent loop, and the storage for agents, sessions, and session history.

The model changes status too. Under cloud sandboxes (the default) and self-hosted sandboxes, it always runs at Anthropic. Self-hosted Managed Agents is the only one of the three options where the model can run either at Anthropic or at a provider that you choose.